Fixing a security issue found during compliance work used to require manual research followed by manual implementation. To remove that step for its customers, the trust management company Vanta automated its remediation instructions, so that customers receive precise fixes written as code. The model that produces them is Claude, which Vanta accesses through the Claude Platform, as reported in its Claude customer case study.